If a local Code session in Claude Desktop on 3P runs a hook that didn't come from the device's settings, or if the organization's plugin hooks don't run there, one place to look is the Enterprise Admin Console. From Claude Desktop version 19.56994.0 onward, the Claude Code settings in that console are able to do both things: supply extra hooks to local Code sessions and switch off plugin hooks in them.